Noor's sandboxed tool requests a web address containing `..` in its path and receives a 400 response that her filter never logged. The response carries `X-Proxy-Error: ambiguous-request-target`, which comes from Anthropic's Sandbox Runtime (srt) and its `network.ambiguousRequestTarget` option.

A target is ambiguous when its normalised form names another path than the client's spelling. Normalising resolves dot segments and `%2e`, reads `\` in the path as `/`, and collapses a run of leading slashes to one. Upstream servers differ in how they read such spellings, so a policy that judged one reading can be got around through another.

The default value, `"refuse"`, answers 400 before the `filterRequest` callback is asked, forwards nothing and records a violation. Noor can have her tool send a path that normalising leaves unchanged.